How much money would a business owner let software prepare for sending? A risk analyst at a bank, asked to forecast how customers might use an automated payment helper, assumes they would test it with tiny sums first.

Qonto's AI Lab made the same guess, and customers behaved differently. In the Claude case study on Qonto, Sophie Cornay, the lab's Business Unit Manager, said: "We were quite surprised to see transfers of 100,000 euros with agents. We were thinking maybe people would start with a very low amount, and no: when they trust, they just do it."

The analyst should note the condition attached to those €100,000 transfers. Qonto's AI agents, which run their most complex work on Claude, prepare the transfer and then wait. Final approval always stays with the customer by design, so the money moves only after a person confirms it.